Reading the time at which a Claude Managed Agents agent was archived takes one more step in Java than reading an ID or a version. The SDK wraps this value in an optional on the object that `client.beta().agents().archive(...)`, a beta method, returns. Code that wants the time itself has to unwrap it first. The accessor concerned is `archivedAt()`, and `orElseThrow()` is an example of the unwrapping call.

```java
var archived = client.beta().agents().archive(agent.id());
var time = archived.archivedAt().orElseThrow();
```